**Limits of Claude Enterprise project tags: timing and scope**

Project tags, the Claude Enterprise beta for grouping spend by codes like a client-matter number, have two limits on what gets tagged. Work done outside a project isn't tagged, and neither is spend from before the tag was set. For that reason Anthropic's November 6, 2026 changelog entry advises organizations to "set tags before the work starts."